**Q: My understanding is that J.Crew didn't pick a single Claude model for Style Advisor and used several instead. Is that right?**

That is right. J.Crew's team built Style Advisor, the AI stylist it launched on JCrew.com on November 12, 2026, with Claude Code and multiple Claude models ranging from Fable to Haiku. Each model was matched to the work it does best. Claude Fable 5.1 was used to plan how the stylist should reason, and Claude Opus 5.5 was used in Claude Code to build a working prototype. In live conversations, Claude Sonnet 5.5 acts as the stylist, and Claude Haiku 5.5 takes on quick, focused tasks.